Public reference data cannot stand in for a payer's own records in the anthropics/healthcare fraud-detection skill. Six tables have to come from the customer's claims system or 834 feeds: `inpatient_stays`, `enrollment`, `members`, `claim_dx`, `claim_lines` and `claims`. This data is non-public, and `LOAD-CLAIMS.md` governs how it is mapped into its database, which is named `corpus.duckdb`.